To save a disk read, the renewal service of an auction-catalog writer loads its authentication JWT once at startup and keeps it in a global variable. A teammate also suggests listing the wanted permissions in each renewal.

Both ideas break the refresh rules for Linked billing, part of the Claude Platform OAuth beta. The JWT is the client assertion, which authenticates the app to `auth.claude.com`, and it has to be read from its file again for every refresh. The request also sends no `scope` parameter. In Python:

```python
def client_assertion() -> str:
    return Path(os.environ["CLIENT_ASSERTION_FILE"]).read_text().strip()

request = {
    "grant_type": "refresh_token",
    "refresh_token": tokens.refresh_token,
    "client_id": CLIENT_ID,
    "client_assertion_type": "urn:ietf:params:oauth:client-assertion-type:jwt-bearer",
    "client_assertion": client_assertion(),
}
```

Building `request` inside each refresh calls `client_assertion()` every time, so each auction house's renewal uses what the file holds at that moment.